An engineer at a lighting studio writes a Python tool that sets a brightness value held in his own program's memory. Calling it twice with the same number changes nothing further, and it never contacts anything outside the program. He wants both traits declared on the tool.

The Claude Agent SDK has a tool annotation (optional Boolean metadata about a custom tool's behavior) for each. `idempotentHint` states that repeated calls with the same arguments have no additional effect, and it defaults to `false`. `openWorldHint` states that the tool reaches systems outside your process, and it defaults to `true`. His tool differs from both defaults, so he sets both:

```python
from claude_agent_sdk import tool, ToolAnnotations


@tool(
    "set_brightness",
    "Set the brightness level",
    {"level": float},
    annotations=ToolAnnotations(idempotentHint=True, openWorldHint=False),
)
async def set_brightness(args):
    return {"content": [{"type": "text", "text": "..."}]}
```

These hints are descriptions rather than enforcement, so they must match what the handler really does.